**The numbers 1,568, 2,576 and 4,784 in Claude vision**

On Claude's standard resolution tier, 1,568 appears twice: it is the most pixels either side of an image may have, and also the most visual tokens the image may cost. On the high-resolution tier the two caps differ, at 2,576 px for a side and 4,784 tokens. Claude settles on the biggest dimensions, with proportions preserved, that stay within both caps for the model's tier. The pixel cap is called the edge limit, and the token cap is the visual token limit.